`Deserialize()` turns a raw HTTP response in the Anthropic C# SDK into the typed object that the Claude API call usually gives. It is called on the result of a `WithRawResponse` request and is awaited. For `Messages.Create`, the outcome is a `Message`. The response variable is declared with `using var`.

```csharp
using var response = await client.WithRawResponse.Messages.Create(new MessageCreateParams
{
    Model = "claude-opus-5-6",
    MaxTokens = 1024,
    Messages = [new UserMessageParam { Content = "Hello" }],
});

Message message = await response.Deserialize();
Console.WriteLine(message.ID);
```